`MAX_CONCURRENT` caps how many subagents run at the same moment in Anthropic's Python orchestration mode example for the Claude API, which fans tasks out in parallel. It is set to 10, while `MAX_TOTAL_SUBTASKS` lets the model queue up to 200 subtasks in one Workflow call when `DOC_TEST_MODE` is unset. Separate limits allow a large backlog to be planned without launching everything together. The PHP port is sequential and ignores `MAX_CONCURRENT`.

```python
MAX_CONCURRENT = 10
MAX_TOTAL_SUBTASKS = 2 if DOC_TEST_MODE else 200
```